**Am I right that Claude's Jitter connector can only generate new animations and can't touch the ones I've already made?**

No, it handles existing work too. The Jitter connector's listing in the Claude marketplace gives Claude three abilities in the Jitter motion design platform. Creation is the first: Claude can make new Jitter files and animations from your ideas and briefs. The second covers what you already have, since Claude can browse, inspect and edit existing files and animations. The third is previewing: Claude can capture screenshots of artboards or layers to show the results. One of the listing's sample prompts relies on the second ability: "Find my Launch Campaign file, make the animations more dynamic".